A recruiting coordinator at a publishing house spends her days switching among team messages, meeting invitations and her inbox. She asks which of those everyday tools Anthropic's HR Plugin can connect to and what each connection would be for. The plugin's README lists three communication categories among its MCP integrations, each with example tools.

Chat, with Slack and Teams as examples, enables team announcements and candidate coordination. Calendar, with Google Calendar and Microsoft 365 as examples, enables interview scheduling and the onboarding calendar. Email, with Gmail and Microsoft 365 as examples, enables offer letters and candidate communications.

Microsoft 365 appears twice, under both Calendar and Email. None of these connections is required, since every command and skill in the HR Plugin works standalone. The full list of supported integrations is in the plugin's CONNECTORS.md file.